**One gateway, many secrets**

Mei maintains a shared gateway that receives event callbacks for dozens of agent subscriptions, each signed with its own secret. Her first draft tried every stored secret in turn until one matched. The Model Context Protocol (MCP) Events Extension, specified in SEP-3415 (created 2026-10-05, status Final), makes that loop unnecessary. Each webhook delivery includes an MCP-specific header, `X-MCP-Subscription-Id`, whose value is the subscription `id` that the server returned from `events/subscribe`.

```
X-MCP-Subscription-Id: sub_a3f1c8e2b0d49f7e
```

Mei keeps a table from `id` to secret. When a POST arrives, she reads this header, picks the matching secret and verifies `webhook-signature`, all before parsing the body. The `id` is a routing handle and not a capability: it may be logged, and knowing it authorizes nothing. The signature check is still required before the delivery is processed.